Nadia's documentation assistant recovers from dropped connections by asking Claude to continue a streamed Messages API reply. Her code always glues the saved text and the resumed text together with a space, and users sometimes see broken words such as "distri butes".

The correct join depends on where the interruption fell. When it fell between two words, the texts need a space: "appears as" plus "a single" gives "appears as a single". When it fell inside a word, a space splits the word, so "and distri" plus "butes" joins with nothing to give "and distributes".

To avoid guessing, her app can remove the last word of the saved text before resuming, then put back the space unless the resumed text starts with a space or punctuation. This works in languages that put spaces between words. The app should then replace the on-screen text with the joined reply.